**Q: A coworker says the share action object in the Zoom Video SDK can give me raw data for a screen share too, not only a rendered view. True?**

True. Per the Zoom plugin's Windows Video SDK guide (`anthropics/knowledge-work-plugins`), `IZoomVideoSDKShareAction`, the object received in the `onUserShareStatusChanged` callback, offers both paths. `getShareCanvas()` returns an `IZoomVideoSDKCanvas*` for SDK rendering, and `getSharePipe()` returns an `IZoomVideoSDKRawDataPipe*` on which you call `subscribe(resolution, delegate)`. The action also describes the share: `getShareStatus()` returns `ZoomVideoSDKShareStatus`, `getShareType()` returns `ZoomVideoSDKShareType`, and `getShareSourceContentSize()` returns `ZoomVideoSDKViewSize`. The remaining methods are `getShareSourceId()`, `isAnnotationPrivilegeEnabled()` and `getRemoteControlHelper()`, which is marked for Windows and Mac.